Two co-founders, Lena and Arjun, each have Claude coordinating work on the same product: hers covers the frontend and his covers billing. They'd like to combine everything into one space that both can open and direct.

Projects in Claude Code, in public beta on Pro, Max, Ultra, Team, and Enterprise plans, doesn't allow that. A project, the ongoing conversation where Claude starts a thread for each task, belongs to one user and can't be shared with another user. Two projects can't be merged into one either, so Lena and Arjun each keep their own, and each project uses its owner's GitHub access and connectors. If they want Claude somewhere both can give it work and steer it, Claude Tag puts Claude in a team's Slack channels on Team and Enterprise plans.